EFS, short for Enterprise Frontier Safeguards, is a beta that Anthropic unlocks for a Claude Platform on AWS organization only when two conditions hold together. The organization must have accepted the EFS terms, and Anthropic must hold a record that the organization doesn't process protected health information (PHI). Neither condition is enough alone. The record has a consequence of its own: it rules out HIPAA readiness for that organization. A company with both a Business Associate Agreement and Legacy Zero Data Retention should use a new organization and not confirm that its current one is PHI-free.